# Incident write-up (illustrative): the nightly report that stopped arriving

This invented scenario shows how a model retirement plays out in Claude Managed Agents (beta) when a migration is only half finished.

**Background.** A reporting agent was used in two ways: a scheduled deployment started a session every night, and analysts kept a few long-lived sessions open. Before the retirement date, an engineer updated the agent to a supported model and considered the work done.

**First symptom.** After the retirement, the nightly run failed, and no later run began. A scheduled deployment stays on the agent version it already had, just as version pins and agents that list the agent do. That old version used the retired model, so the next run failed and the deployment ceased starting sessions.

**Second symptom.** Analysts saw each new turn in their open sessions fail with a `session.error` event of type `model_request_failed_error`. Those sessions had been created on the old model, and the model of an existing session can't be changed.

**A dead end.** One engineer tried naming the old model in a session override, which is a model setting supplied when a session is created. The API returned a 400 error, as it does for any request that sets a retired model on an agent or in an override. An override does help in the opposite direction: with a supported model, it replaces an agent's retired model for that one session.

**Resolution.**
- The deployment was moved to the new agent version.
- Analysts created new sessions with the updated agent.
- The team searched for remaining version pins and listing agents, and noted that each additional agent they updated would gain a new version whose dependents must be moved as well.